**Xero plugin for Claude: are the org tools really spelled with an "s"?**

Yes, they use the British spelling "organisation". The Xero plugin has three organisation tools, and the exact names are:

- `get_organisation_info`
- `get_organisation_financial_year`
- `get_connected_organisations`

The first two have the singular "organisation" directly after the `get_` prefix. The third follows a different pattern, with the plural "organisations" at the end of the name. If you search the plugin's tool list on the Claude marketplace using the American spelling with a "z", you won't match any of the three, so use the "s" form when you refer to them.